**History-rewrite markers in local session transcripts**

A marker message (provenance type `synthetic_marker`, meaning the endpoint generated it) appears in a Compliance API local session transcript where the client rewrote or compacted its conversation history mid-session. The transcript then continues with the new content that the client sent. One condition changes this: the Claude Enterprise organization has a finite retention period and the new content includes assistant messages. In that case the new content is withheld up to and including its last assistant message, and a second marker notes this. Only the user messages after that point are shown, followed by the rest of the session.